**Four Claude models compared by price and speed (November 12, 2026)**

Anthropic published this comparison in its November 12, 2026 article on using Claude Opus 5.5 for knowledge work. Prices are per million tokens and apply to usage billed by the token.

| Model | Input | Output | Relative speed |
|---|---|---|---|
| Claude Haiku 5.5 (prompts up to 100k tokens) | $0.10 | $0.50 | Fastest |
| Claude Haiku 5.5 (longer prompts) | $0.50 | $2.50 | Fastest |
| Claude Sonnet 5.5 | $2 | $10 | Fast |
| Claude Opus 5.5 | $4 | $20 | Moderate |
| Claude Fable 5.2 | $8 | $40 | Moderate |

Subscribers see the price differences in another form. On Pro, Max, Ultra, and Team plans, a higher-priced model uses up a person's limits faster.

The least expensive model is also the quickest. Haiku 5.5 is built for quick lookups and for high-volume work such as writing summaries and sorting data. No earlier Haiku model had effort controls, which let a user ask for a more careful pass before switching to a larger model. Anthropic describes Haiku 5.5 as best suited to short, narrowly scoped tasks and points users to Opus 5.5 for longer analysis.

At the other end of the price list, Fable 5.2 costs twice as much per token as Opus 5.5 and shares its Moderate speed rating. Every paid Claude plan offers Fable 5.2, although the way it draws on usage varies by plan. Outside limited-time launch offers, it is not included in the limits of Pro plans, or of standard seats on Team and seat-based Enterprise plans, so in those cases it runs on usage credits.